**Our admin pushes `ANTHROPIC_MODEL` to everyone through Claude Code server-managed settings. Will each developer have to click "approve" for that?**

No. Server-managed settings are the configuration Claude Code fetches from Anthropic's servers for Team and Enterprise organizations, and several kinds of delivered `env` variables take effect with no security approval dialog. Model selection and behavior variables are among them, for example `ANTHROPIC_MODEL`, `DISABLE_PROMPT_CACHING` and `CLAUDE_CODE_EFFORT_LEVEL`. The same goes for feature and command toggles, terminal UI and accessibility options, and numeric limits, budgets and timeouts.

Context window and compaction variables such as `DISABLE_AUTO_COMPACT` are silent too, with an exception: `CLAUDE_CODE_DISABLE_1M_CONTEXT` is not in that group and can require the user's approval.